A bike shop's database already holds years of orders for each rider, yet its new assistant greets regulars as strangers. Tomasz, the developer, has been pasting order summaries into the first message by hand. Claude Managed Agents offers a better route: seeding a memory store. A memory store is a collection of files that an agent sees under `/mnt/memory/{store-name}`, and the application has full read and write access to the same files through the REST API.

Tomasz can write what the shop already knows, such as account profile details or purchase history, into the rider's store with `client.beta.memory_stores.memories.create` in the Anthropic Python SDK. The agent then starts informed. Timing matters: in a real application, the seeding step runs before any sessions are created. Memory stores belong to the Claude Managed Agents public beta, so the API may change before general availability.